The Synapse.org connector lets Claude get the custom metadata of entities in Synapse, such as files and datasets. For a file, a prompt might read "What are the annotations and metadata for file syn4553239?" For a dataset, it might read "Show me the custom metadata fields for dataset syn66364675". Retrieval follows the access controls defined for each Synapse project.